One request is enough to recover from a Claude refusal when the API does the retrying, whereas a retry by the SDK's beta client-side fallback middleware takes two. For that reason, developers who have access to server-side fallback should use it. Those calling the Claude API over HTTP, or needing custom retry logic, write the retry themselves. They use fallback credit for it, the credit that avoids billing a second cache write for a cached conversation.